**Glossary: permission vocabulary in Claude Managed Agents**

These terms describe how a Managed Agents session decides whether a tool call may run.

**`permission_policy`**: the setting on a tool that governs how its calls are evaluated. Two types can lead to an approval request: `always_ask` and `auto`.

**`always_ask`**: written `permission_policy: { type: 'always_ask' }`. Calls to such a tool evaluate to `ask`, and the session sits idle until the client sends its decision. Async tools are an exception: only the call itself is held, and the idle event might never arrive.

**`auto`**: written `permission_policy: { type: 'auto' }`. The server judges the call. When it reaches no determination, the call can come out as `ask` and wait for the client. When the server denies the call, nothing waits: an error tool result goes to the agent and the session carries on.

**`evaluated_permission`**: the outcome carried on an `agent.tool_use`, `agent.mcp_tool_use` or `agent.custom_tool_use` event. The value `'ask'` means that the client owes a decision. The value `'deny'` means that the server has already refused the call.

**`reason_code`**: the server's explanation of a denial under `auto`, found at `evaluation.evaluated_permission.reason_code`. Its value is `'high_risk'` or `'indeterminate'`. A call denied for either reason stays outside the confirmation flow, and sending a confirmation for it returns a 400.

**`user.tool_confirmation`**: the event that a client sends to settle a call evaluated to `ask`. Its `result` is `'allow'` or `'deny'`.

**`deny_message`**: optional text on a `user.tool_confirmation`, used only together with `result: 'deny'`. The text is passed back to the agent, which tells the model why its call was turned down.